**Q: I've sent plenty of escalations that just said "please look at this" and heard nothing back. Does the customer-escalation skill in Anthropic's customer-support plugin make the request any more concrete?**

Its escalation brief template has a section named What's Needed that calls for a specific ask and a deadline:

```
### What's Needed
- [Specific ask — "investigate root cause", "prioritize fix",
  "make product decision on X", "approve exception for Y"]
- **Deadline:** [When this needs resolution or an update]
```

The sample asks range from investigating a root cause or prioritizing a fix to making a product decision or approving an exception. The deadline can refer to either full resolution or an update. In the template, What's Needed sits after Customer Communication and before Supporting Context.